**Leaving `mcp-client-2025-04-04` behind: two edits**

The beta header `mcp-client-2025-04-04` selects a deprecated version of Claude's MCP connector, which links the Messages API to remote Model Context Protocol servers. Migrating to `mcp-client-2025-11-20` involves two edits. Replace the header value. Then remove `tool_configuration` from each server definition and express those settings as an MCPToolset object (type `mcp_toolset`) in the `tools` array. An old `allowed_tools` list of `["tool1", "tool2"]` becomes the following.

```json
{
  "tools": [
    {
      "type": "mcp_toolset",
      "mcp_server_name": "example-mcp",
      "default_config": { "enabled": false },
      "configs": {
        "tool1": { "enabled": true },
        "tool2": { "enabled": true }
      }
    }
  ]
}
```